**Q: Which code execution version do I need if I want the interpreter to remember things? I'm on `code_execution_20250825` now.**

The feature is called REPL state persistence, meaning that Python interpreter state such as variable bindings carries over across requests that reuse the container. In the beta Claude Messages API, `code_execution_20260120` is the version that adds it on top of `code_execution_20250825`. Version `code_execution_20260521` has REPL state persistence too, so either of those two types is a candidate for you.

One condition to know before switching: the persistence in `code_execution_20260120` applies with programmatic tool calling. The `name` stays `"code_execution"` in each case, so only `type` changes:

```json
{"type": "code_execution_20260120", "name": "code_execution"}
```